Every Monday, a trade association analyst rereads the same handful of websites to see whether anything has changed, and general searches often bury the specialist material he wants.

Two features of Parallel Search, a plugin in the Claude marketplace, address this. According to its listing, "You can also search specialized sources and set up web monitoring to track changes over time." The first helps with the specialist material. The second could take over the weekly rereading.

Monitoring comes with two conditions. It requires sign-in, so it is not among the features that work without a Parallel account. It also costs money per run: "Each scheduled monitor run is billed." The number of runs he schedules therefore affects what he pays. Tool availability varies by account and client.